Two roommates are studying for the same exam. Priya missed several planned sessions while caring for a sick parent, and Tom has finished everything early. Both use the study-plan skill from the law-student plugin in Anthropic's claude-for-legal repository, and the skill has an instruction for each case.

It recognizes falling behind when scheduled sessions are not appearing in `session_history`, the list of completed sessions in `study-plan.yaml`. For Priya, the skill tells Claude to adjust in one of two ways: compress coverage, or note the gap and ask her. For a student who is ahead, like Tom, it tells Claude to open up time for deeper drilling on weak subjects.

These adjustments happen when any skill detects the plan is stale, or when either roommate runs the update:

```
/law-student:study-plan --update
```